**Migration note: removing the beta path from Python and TypeScript caching calls**

Prompt caching lets the Claude API reuse a previously processed prompt prefix. In Anthropic's Python and TypeScript SDKs it is available on `client.messages`, with no beta prefix. Code that still goes through the old beta path fails, typically after an SDK upgrade or when it was copied from an outdated example.

| SDK | Search the codebase for | Error it produces |
| --- | --- | --- |
| Python | `client.beta.prompt_caching.messages.create(**params)` | `AttributeError: 'Beta' object has no attribute 'prompt_caching'` |
| TypeScript | `client.beta.promptCaching.messages.create(/* ... */)` | `TypeError: Cannot read properties of undefined (reading 'messages')` |

The edit is a deletion in both languages. Python code loses `beta.prompt_caching` and becomes `client.messages.create(**params)`. TypeScript code loses `beta.promptCaching` and becomes `client.messages.create(/* ... */)`.

After the edit, check each request for `cache_control`. Calling the standard method does not enable caching on its own, because the Messages API caches only when you opt in. You can place the field at the top level of the request, which is automatic caching, or on individual content blocks, which sets explicit breakpoints. A migrated Python call with automatic caching on `claude-opus-5-6` looks like this:

```python
client = anthropic.Anthropic()

response = client.messages.create(
    model="claude-opus-5-6",
    max_tokens=1024,
    cache_control={"type": "ephemeral"},
    system="You are an assistant that reviews recipes for clarity.",
    messages=[
        {
            "role": "user",
            "content": "Review this recipe for lentil soup.",
        }
    ],
)
print(response.usage.model_dump_json())
```

The printed usage includes `cache_creation_input_tokens` for tokens written to the cache and `cache_read_input_tokens` for tokens read from it.